**What cron format and timezone string do Claude Managed Agents scheduled deployments take?**

Scheduled deployments (beta header `managed-agents-2026-04-01`) start an agent session on a recurring schedule. The `expression` is standard POSIX cron with five fields: `minute hour day-of-month month day-of-week`. Minutes are the finest granularity. The `timezone` is an IANA identifier such as `"America/Los_Angeles"` or `"America/New_York"`. In the Python SDK, this is the `schedule` argument to `client.beta.deployments.create`:

```python
schedule={
    "type": "cron",
    "expression": "0 20 * * 5",
    "timezone": "America/Los_Angeles",
}
```

That expression means minute 0, hour 20, on day-of-week 5, which is Friday at 8:00 PM Los Angeles time. After creating the deployment, read `schedule.upcoming_runs_at` in the response to see the next fire times and check that they match your intent.